`confluent-skill-creator` belongs to the Streaming Skills Plugin, listed in the Claude plugin marketplace on claude.com. Its job is to create Confluent-specific skills for external users. The skill is meant to be used when someone wants to create, build or author a new skill related to technologies that include Confluent Cloud, Confluent Platform, Apache Kafka and WarpStream.